**`stopDetails`, `StopDetails` and `stop_details` on idle events**

`stop_details` is written `stopDetails` in Java and PHP and `StopDetails` in C# and Go. Idle events use it to report a refusal in Claude Managed Agents (beta) sessions with async tools. On a `requires_action` event, the refusal appears even when it gave no category or explanation. On an `end_turn` event, it appears only if it gave one of the two. Later idle events can repeat the report until the next model request, so each repeat shouldn't be counted as a new refusal.